The on-call alert for a food-delivery support bot says only "Claude call failed." The engineer who wakes up cannot tell whether the request never got through or the API answered with an error.

The Anthropic Python SDK separates those cases and stores the detail in different places. `APIConnectionError` is raised when the SDK can't reach the API; a timeout raises its subclass `APITimeoutError`. The underlying exception is in `__cause__`. `APIStatusError` is raised when the API returns an error response: `status_code` holds the status, and `response` holds the raw `httpx2.Response` with its headers.

```python
import anthropic

client = anthropic.Anthropic()

try:
    client.messages.create(
        max_tokens=1024,
        messages=[{"role": "user", "content": "Where is my order?"}],
        model="claude-opus-5-6",
    )
except anthropic.APIConnectionError as err:
    print("Unreachable or timed out:", err.__cause__)
except anthropic.APIStatusError as err:
    print("Error response:", err.status_code, err.response.headers)
```

Because `APITimeoutError` is a subclass, the first `except` clause catches timeouts too.